**Reconnecting to a Claude Managed Agents stream without losing events (TypeScript)**

A Claude Managed Agents session delivers its events over server-sent events (SSE), and SSE offers no replay. When a connection drops partway through a session, simply opening a new stream resumes from the present moment, and everything emitted during the gap is lost without any warning. The fix combines the stream with the event history, using the SDK's `client.beta.sessions.events` methods.

1. Open the stream first with `client.beta.sessions.events.stream(session.id)`. From that point the server buffers new events for you.
2. Before reading anything from the stream, iterate over the full history with `client.beta.sessions.events.list(session.id)`, handling each event and recording its ID.
3. Consume the live stream, handling only events whose IDs you haven't recorded.

```ts
const seenEventIds = new Set<string>()
const stream = await client.beta.sessions.events.stream(session.id)

for await (const event of client.beta.sessions.events.list(session.id)) {
  if (!event.processed_at) continue
  seenEventIds.add(event.id)
  handle(event)
}

for await (const event of stream) {
  if (!('id' in event)) continue
  if (!seenEventIds.has(event.id)) {
    seenEventIds.add(event.id)
    handle(event)
  }
  if (event.type === 'session.status_terminated') break
  if (event.type === 'session.status_idle' && event.stop_reason.type !== 'requires_action') break
}
```

Here `handle` is your own function. Two `continue` lines need explaining. In the history loop, an event without `processed_at` (the timestamp set when processing finishes) is still queued. It is left out of both `handle` and the seen set, since the stream will deliver it after it is processed. In the live loop, live preview events carry no `id`, so ID-based deduplication has nothing to compare and the loop passes over them.